**Where's the resume endpoint for Claude Managed Agents? A user comes back tomorrow and I need the same session to carry on.**

Resuming uses the call that you already make to talk to the agent. Sessions persist between interactions, so sending a new `user.message` event to an idle session continues it. Your application has to store the session ID and pass it back when the user returns. With the Python SDK:

```python
client.beta.sessions.events.send(
    session.id,
    events=[
        {
            "type": "user.message",
            "content": [
                {"type": "text", "text": "Pick up the refactor from yesterday."},
            ],
        },
    ],
)
```

In production, replace `session.id` with the stored ID of the session to resume. If you want to follow the reply live, open the event stream before you send, because a stream delivers only events emitted after it opens. Managed Agents is in beta.